"Add to your team" is the button that puts an extension on an organization's desktop extension allowlist in Claude Desktop. After enabling the allowlist, an Owner or Primary Owner of a Team or Enterprise plan goes to Organization settings > Connectors, selects the "Desktop" tab, clicks "Browse extensions", selects the extension, and clicks "Add to your team". The extension then appears in the allowlist. To take it off, the Owner clicks the "..." button and "Remove from allowlist."